On a weekend, a hobbyist game modder wants to practice Agent Battle at home, with no organizer and no event address to enter. Agent Battle is the workshop in anthropics/cwc-workshops where a Claude Managed Agent drives a Minecraft bot to collect diamonds.

He has no event details to export. Three values, `EVENT_URL`, `LEADERBOARD_KEY` and `MC_SEED`, come from the `.env.event` file in the workshop directory, and `setup.sh` reads that file automatically. For that reason the `/cwc-setup` Claude Code command tells Claude not to block on them. Its check just displays the address:

```bash
[ -f .env.event ] && grep EVENT_URL .env.event || echo "NO .env.event"
```

When `.env.event` has an empty `EVENT_URL`, setup runs in SOLO mode, meaning a local event server plus one quick-tunnel. That mode is the correct one for at-home practice.